**One CI run, moment by moment: a GitHub Actions job reaches the Claude API**

Follow a single GitHub Actions job that calls Claude through Workload Identity Federation (WIF), the mechanism that lets a workload authenticate to the Claude API with a signed token from its own identity provider instead of a stored API key.

*The job obtains proof of identity.* GitHub Actions offers an OIDC endpoint that issues a JWT (a signed JSON Web Token) to the job. Its `iss` claim names the provider, here `https://token.actions.githubusercontent.com`, and `sub` together with other claims pins down which workload is asking. A Kubernetes pod would use a projected service-account token at this point, a Google Cloud workload would ask the metadata server, and an Azure workload would use the Instance Metadata Service (IMDS).

*The Anthropic SDK makes the trade.* It sends the JWT to `POST /v1/oauth/token` under the `jwt-bearer` grant defined in RFC 7523.

*Anthropic checks the JWT twice.* One check is against the issuer's JWKS, the public keys that verify the provider's signatures. The other is against the match conditions of the federation rule, the resource that maps qualifying JWTs to a service account.

*An access token comes back.* The response follows RFC 6749 §5.1 and carries a short-lived token shaped like `sk-ant-oat01-...`. That token acts on behalf of the service account that the rule targets.

*Ordinary API calls follow.* The SDK attaches the token to each request. If the job runs long, the SDK repeats the exchange before expiry, so the job's code contains neither an API key nor refresh logic.

When the exchange needs debugging, or the job is written in a language with no SDK support, the same HTTP request can be sent directly.